**What does a failed memory tool result look like on the wire?**

*JSON, please.*

When a file operation from Claude's memory tool fails in your handler, reply with a `tool_result` block. Its `tool_use_id` matches the request that failed, `content` carries the error message, and `is_error` is `true`:

```json
{
  "type": "tool_result",
  "tool_use_id": "toolu_01C4D5E6F7G8H9I0J1K2L3M4",
  "content": "Error: The path /memories/notes.txt does not exist",
  "is_error": true
}
```

Here Claude asked for a path that does not exist. Your application builds this block because the memory tool is client-side: Claude requests operations and your code runs them. Each command has its own error messages, and the error-handling patterns are similar to those of the text editor tool.